"Claude for Investing Teams," an on-demand Anthropic webinar, names four audiences at private-markets firms: deal teams, analysts, portfolio operations and investor relations (IR) professionals. It is meant both for people who are just getting started with Claude and for those looking to scale it across their team. Anthropic says attendees will leave with "a concrete picture of what works and where to begin."